Where does the new component go on the network map, and what does it run on? Hana, a systems administrator at a publishing house, has to answer both questions before she can request a machine for it. The self-hosted Agent Proxy for Claude Code is a Linux program, so she needs a Linux host. Her organization runs it in its own network. Its place is in the middle: self-hosted Claude Code sessions are on one side, and the services those sessions call are on the other. From that position the proxy checks requests with Anthropic's servers and adds the organization's credentials to the allowed ones. Hana draws it between the runners and the internal services, with a line out to Anthropic. The proxy is in beta, announced December 18, 2026.